**Keeping sandbox-loosening settings off in a managed policy**

An administrator who requires Bash sandboxing in Claude Code may also want the options that weaken it to stay off. A managed policy does this by giving each such option the value `false`. Five of them sit directly in the `sandbox` object: `enableWeakerNestedSandbox`, `enableWeakerNetworkIsolation`, `allowAppleEvents`, `allowNestedUserNamespaces` and `allowNewRepositories`. The `sandbox.filesystem` object contains `disabled`, and the `sandbox.network` object contains `allowAllUnixSockets` and `allowLocalBinding`.